**How an MCP server checks whether the user finished at the URL**

A retried request following a URL mode elicitation has two possible replies: the final result, or a further `InputRequiredResult`, the response that asks for more input. The Model Context Protocol (MCP) server chooses between them by working out whether the user's interaction at the external URL is complete. In version 2026-07-28 of the specification, it can learn this from state it stored itself or from the `requestState` that the client echoes back with the retry.